**How `allowed_domains` and `blocked_domains` combine across agents**

`allowed_domains` names the only hosts that a web tool can reach, and `blocked_domains` names hosts that it can never reach. The two merge differently in a Claude Managed Agents (beta) multiagent session. With `allowed_domains`, `web_search` or `web_fetch` reaches a host only when every applicable list covers it. With `blocked_domains`, the lists add together, so a host blocked by any one of them is off limits. As a result, an agent listed in `predefined_agents` of `subagents` can narrow a tool's reach and cannot widen it.